The code in Claude Academy's "Introduction to Evals" is Python, with one addition: a GitHub Actions workflow written in YAML, which appears in the "Evals in production" lesson. Being able to read the Python and the YAML is enough. The "Evals in production" lesson also assumes that you know pull requests and CI checks, so that background is a prerequisite for that particular lesson.